Whether a deploy problem pages someone depends on its reach and harm. If a single service can't deploy but has a workaround, its owner gets pinged during business hours. If the whole fleet is blocked from deploying, or users are being hurt by a regression right now, the problem is page-severity as `ONCALL.md` defines it. These thresholds are example content from the escalation guidance in the deploy-rollout triage reference of Anthropic's On-Call Kit.